**Q: Marking aside, what else can a teacher do with Dolly? I spend ages making worksheets for different ability groups, and I worry about where AI gets its facts.**

Anthropic's Dolly case study describes three features beyond instant quiz grading. Claude-powered agents on Dolly's platform research topics before generating assignments, and they provide sources so that the content can be verified. Teachers can create differentiated materials, meaning versions suited to various ability levels, in minutes instead of hours. The system also maintains real-time student reports based on AI-analyzed performance data. Dolly offers these features to UK teachers using Claude in Amazon Bedrock.